**I already have hooks set up for Claude Code in my terminal. Do I need to rewrite them for my Agent SDK app?**

No. Hooks defined in `settings.json`, called filesystem hooks, are the type best suited to sharing between Claude Code CLI sessions and Claude Agent SDK sessions. They are the same hooks you configure for interactive Claude Code. The SDK loads them when `settingSources` (`setting_sources` in Python) includes the relevant source, so including `"project"` picks up hooks from `.claude/settings.json`:

```python
options = ClaudeAgentOptions(setting_sources=["project"])
```

Omitting the option also works, since `query()` then reads the same filesystem settings as the CLI. Passing an empty list disables user, project, and local settings, so hooks in those files won't load.